**A one-function fix that touched four files**

The maintainer of an open source date parsing library asked a Claude Sonnet 5.5 agent to fix a leap year bug. The diff contained the fix, plus a new test, a documentation note and a small fixture file. She wonders whether her configuration is wrong.

Nothing is misconfigured. When coding, Claude Sonnet 5.5 tends to add tests, documentation and small supporting files without being asked, matching the conventions of the repository. The requested change itself stays close to the request, and most teams welcome the extras.

Lowering `effort`, the Claude API setting for how much the model thinks, will not remove the habit, because it appears at every level and grows at higher effort. If she wants only the explicit change, she can add a system prompt instruction telling the model not to add unrequested features, tests, files, docs or refactors, and to mention them at the end instead.